Non-technical employees needed neither complex setup nor extensive training to start using Claude once they had access, according to the leader of one company's AI transformation effort. She attributed this seamless adoption to the natural, conversational way Claude communicates, which suited people who could find typical AI interfaces difficult. The speaker is Olga Pirog of IG Group, quoted in Anthropic's customer case study.